**`Handler` or `onCompleteFuture()`: two completion signals in the Anthropic Java SDK**

`AsyncStreamResponse.Handler<>` and `onCompleteFuture()` both report how asynchronous auto-pagination of a Claude API list ended. The handler implements `onNext(MessageBatch batch)` for items and `onComplete(Optional<Throwable> error)` for the ending, where `error.isPresent()` signals failure. The future form of the Anthropic Java SDK tests `error != null` instead. Below, `pageFuture` comes from `client.async().messages().batches().list()`.

```java
pageFuture.thenAccept(page -> page.autoPager()
    .subscribe(batch -> {
        System.out.println(batch);
    })
    .onCompleteFuture()
    .whenComplete((unused, error) -> {
        if (error != null) {
            throw new RuntimeException(error);
        }
    }));
```